The Messages API is the only API through which the Files API is Available on every supported platform. Those platforms are the Claude API, Claude Platform on AWS, Claude Models on Google Cloud (Anthropic managed), and Microsoft Foundry (hosted on Anthropic), and all models are covered on each. In a Messages request, an uploaded file appears as a `file_id` inside a `document`, `image` or `container_upload` block. Managed Agents, by comparison, is listed on the first three platforms only.